Four platforms get a skill of their own in one Claude marketplace plugin: Facebook Pages through `facebook-organic`, Google Business Profile through `google-business-profile`, Instagram through `instagram` and LinkedIn company pages through `linkedin-pages`. Setup is covered by `local-business-get-started`, and reporting by `local-business-insights`, which brings the count to six. The plugin that bundles these six skills is Windsor.ai for Local Business.